**Q: New to this. Does SEP-1046 come with its own security checklist for client credentials?**

It doesn't lay out a separate one. SEP-1046 is the Model Context Protocol (MCP) proposal, created on 2025-07-23, that recommended allowing the OAuth client credentials flow for machine-to-machine authorization. On security implications, it refers to the existing OAuth security guidance. So if you are assessing either of its two options, JWT Assertions as per RFC 7523 or client secrets via HTTP Basic authentication, that established OAuth guidance is where the proposal directs you. Also read the current MCP specification and its changelog, since SEP-1046 has Final status and does not reflect later protocol changes.